Aisha's batch job calls Claude Code a few hundred times in a row, one short prompt per file. Watching the log, she sees the launch delay repeat on every call, and across the batch it adds up to a long wait.

The fix is the `--bare` flag. Without it, a non-interactive run such as `claude -p` searches for local `CLAUDE.md` files, settings and MCPs (servers that connect Claude to other tools), and the TypeScript and Python SDKs share that default. Adding `--bare` gives roughly 10× faster startup. Aisha appends the flag to each `claude -p` call in her job. Anything the runs need, such as a system prompt, MCP servers or settings, she specifies explicitly with `--system-prompt`, `--mcp-config` or `--settings`, which is the usual recommendation for non-interactive use. The flag is opt-in for now, so she has to include it herself.